**Finding the exact scopes for a Phone call before writing code**

Before implementing a request such as `POST /phone/alert_settings`, a developer needs to know exactly which scopes that one operation uses. The place to look is that operation's page on the Zoom API Hub. This advice comes from the Zoom plugin's Phone reference, `phone.md`, which notes that Zoom Phone API scope names are set operation by operation and are frequently granular.